Audit logs on Claude Enterprise plans include chat sharing activity, and admins can export them. Chat sharing here refers to members giving other people view-only access to a snapshot of a Claude chat on claude.ai, for example by inviting them by email. The export is an admin capability tied to the Enterprise plan, while the settings that control chat sharing are found on both Team and Enterprise plans.